Smaller streamed pieces of schema-constrained output are one trait shared by Claude Fable 5.2, Claude Haiku 5.5 and Claude Mythos Preview, compared with later models. To tell whether another model behaves the same way, read its version number: anything at 5.5 or lower belongs with them, and Claude Mythos Preview is included by name. Together these make up the "earlier models" of Claude's structured outputs feature, which differ from later ones in several respects beyond streaming.